Client-side counting is how advisor calls are limited across a whole conversation, since the Claude API's advisor tool (beta) has no built-in cap at that level. The application tallies each time the executor model consults the advisor model and removes the tool from its `tools` array on reaching the ceiling. The `advisor_tool_result` blocks can stay in the message history. If that history also contains thinking blocks, the removal can trigger a 400 error unless `thinking.block_binding.prefix_mismatch_behavior` is set to `"drop_block"`.